# Questions and Answers: Keeping and Sharing Claude Artifacts by Plan

*Who can see an artifact after Claude makes it?*
An artifact, meaning an output such as a doc, deck, design or dashboard made with Claude, is private until you share it.

*Where do I find it later?*
On a paid plan, look in the Artifacts tab, which holds everything you make regardless of which conversation produced it. You can reopen, edit and share from there. On Free, go back to the conversation, because the artifact stays with it.

*How do I give specific people access?*
For designs, decks and docs, add people by name or email and set each one to view, comment or edit. Docs offer view and edit. You can instead share a link with everyone in your organization. Anyone you share with needs a Claude account to open the artifact.

*What are the choices on Pro and Max?*
Keep the artifact to yourself or share it with anyone who has the link. A design or a deck can also be published as a public artifact. Publishing exposes the artifact alone, and your conversation remains private.

*And on Free?*
You can copy your work, download it, or publish it so that anyone with the link can view it.

*Why is Team or Enterprise different?*
Links there are limited to your organization by default. An Owner or Primary Owner must switch on External sharing, found in Organization settings > Artifacts, before "anyone with the link" sharing outside the organization is possible.